A `401` `authentication_error` returned while an Idira Secure Workload Access (SWA) workload is trading its JWT-SVID (the short-lived SPIFFE identity token SWA issues) for Claude API access means the Workload Identity Federation exchange failed. To learn why, open the Claude Console and go to the Authentication events tab. That tab records the workload's token exchanges and gives the failure reason, which is the starting point for choosing a fix.